Egress gateway connections in self-hosted Claude Managed Agents exist only if you run that gateway. When it runs, the egress gateway connects to the hosts that you list for it and passes those hosts the credential values that you store for them. The server's list of destinations covers the server only, so it does not include this traffic.